**Choosing the secret store explicitly, and which way secrets travel**

A platform engineer, Adaeze, once told the MCP Inspector to keep its tokens and client secrets in a file. Her machine has a working OS keychain, and she now wants everything there without re-entering values.

The environment variable `MCP_INSPECTOR_SECRET_STORE` picks the Inspector's secret store outright, with no probing. It accepts `keyring`, `file` or `memory`.

```bash
MCP_INSPECTOR_SECRET_STORE=keyring mcp-inspector
```

With `keyring`, the Inspector hands the file's secrets over to the keychain, just as it does when it detects a newly available keychain. Existing keychain values win, the file is deleted only after every entry is accounted for, and an undecryptable file stays where it is.

The hand-off runs in one direction only. If Adaeze later switches to `file` or `memory`, the Inspector copies nothing out of the keychain.